Priya leads a small engineering team that is considering moving its services onto Kubernetes on AWS, and she wants Claude's help across the whole path, from a first look to production releases. In the Claude marketplace she finds the Eksplane plugin, listed as "Eksplane for AWS". Eksplane is an AWS/EKS platform, and the plugin's skills cover its lifecycle: trying the whole platform without an AWS account and practising on it, setting it up, adding environments, onboarding applications, deploying, and reviewing plans. Because the trial needs no AWS account, her team can begin learning before anyone opens one. She installs it with the listing's Add to Claude button and starts with the trial.